Godfrey, who administers desktops at a wholesale bakery, learns that an overnight recurring job sent a flour order with nobody at the desk. The purchasing clerk had earlier told Claude to stop asking about that action.

The clerk clicked **Allow for all tasks** for a tool of a plugin's remote MCP (Model Context Protocol) server in Claude Desktop on 3P. While the key `mcpScheduledTaskApprovalLifetimeDays` is unset, such an approval also covers scheduled runs with nobody at the computer, and the approval prompt tells the user so.

To close this path, Godfrey sets `mcpScheduledTaskApprovalLifetimeDays`. Any value has the effect: scheduled runs no longer use users' **Allow for all tasks** approvals for plugin server tools. The clerk's approval remains saved on the device, and scheduled runs would use it again if he unset the key.